During review of a cemetery-records transcription app, a teammate notices that its return page accepts any visit with a code in the URL and immediately acts on it. Anyone could open that address, so how does the server know the visit is real?

Linked billing, the beta Claude Platform OAuth feature that lets customers pay for their Claude API usage, sends the browser back to the app's redirect URI after approval. Two checks come first. The callback's `state` must match the value stored when the approval began, which shows that the same browser returned. Its `iss` must be `https://identity.anthropic.com/users`, which shows that Claude sent it. Stop if either is missing or different.

Only then look for an `error` parameter in place of a code. Its presence means no connection was made, so there is nothing to exchange or save.